**Using a marketplace or remote plugin with the Claude Agent SDK**

Suppose a useful Claude Code plugin is distributed through a marketplace, or lives in a remote repository. The Claude Agent SDK cannot take it from there directly. The procedure has two steps: download the plugin to the machine, then give the SDK the local directory path. The resulting entry in the `plugins` option has the `type` `"local"`, the only kind supported. In TypeScript it looks like this:

```typescript
{ type: "local", path: "/home/user/plugins/my-plugin" }
```